A video production team renders on a remote machine over SSH, and editors complain that Claude Desktop won't let them save their large output files. The studio's administrator wants to lift the size caps.

Setting Claude Desktop's `remoteFileDownloads` key to `all` does that, in version 5.1231.0 or later. Users can then download files of any size, of any type that Claude Desktop doesn't refuse. A fixed list of types such as `.exe` and `.jar` stays refused.

The administrator should check one thing per device first. Where Claude Desktop is the only program on a device that can reach the host, `all` gives users a way to take files off the host in bulk. On such devices, the key belongs at `limited`, set where users can't change it. A machine-scoped profile or policy qualifies, since users can't edit one; the in-app configuration window doesn't.